**Q: We're rolling out Claude Desktop to our staff. Can I manage its settings centrally, and do I need device management software for that?**

Central control is available to administrators on Team or Enterprise plans through system policies. On macOS these are configuration profiles deployed with a mobile device management (MDM) tool, and on Windows they are Group Policy or Intune policies.

Enterprise plan owners have a second route: several Claude Desktop controls can be set in Organization settings (beta) without an MDM tool, unless you need what an MDM key adds. One example is `forceLoginOrgUUID`, which blocks other organizations before anyone signs in. The Organization settings controls need Claude Desktop 4.29.0 or later and follow the account, so they don't apply to a personal account. A matching policy key on a computer wins there.